Workspace update activities in Anthropic's Compliance API do not reveal which tags a workspace has, because neither the keys nor the values of tags are ever recorded in them. What they report is how many tags there were immediately before and immediately after a change, as decimal strings in `previous_value` and `current_value`. That information arrives from `GET /v1/compliance/activities` as an entry of type `tag_count` in the `updates` array of a `platform_workspace_updated` activity.